# Plugin shares in the Plugins API

The Plugins API, part of the Claude API, distinguishes two kinds of Plugin by who owns them. A member-owned Plugin belongs to one person in the organization, and that person can give others access through shares. An organization-owned Plugin has no shares at all, because installation settings take their place.

List Plugin Shares, `GET /v1/organizations/plugins/{plugin_id}/shares`, reports the shares of one member-owned Plugin, with the most recently granted share at the top. If the ID in the path belongs to an organization-owned Plugin, the response is a 404 rather than an empty list.

Each share arrives in the `data` array as a `BetaPluginShare` object with four fields: `type` (always `plugin_share`), `granted_at`, `plugin_id` and `target`. The `target` names the recipient and takes one of three shapes:

| `target.type` | Recipient | Extra field |
|---|---|---|
| `organization` | Every member of the organization | None |
| `rbac_group` | One RBAC Group | `rbac_group_id` |
| `organization_member` | One member | `user_id` |

None of those four fields names the giver, and none needs to: the Plugin's `owner` gave every share in the list. The API can only read shares. Members give them and withdraw them in claude.ai.

Access to the Plugins API depends on the kind of organization. Only Claude Enterprise organizations can use it. Claude Platform (Claude Console) organizations are excluded, and so is any organization with HIPAA readiness enabled.